`/claude-api` covers four tasks around Claude Opus 5.6. Two of them concern migration. This command lists breakages and leaves the code alone:

```text
/claude-api list what breaks moving to claude-opus-5-6. Don’t edit code.
```

This one carries out the migration of an existing project:

```text
/claude-api migrate this project to claude-opus-5-6
```

The remaining two tasks are updating a project's prompts for the model and building a small new app that uses it.